One connector and five components make up the outbound email plugin whose connector points at api.meerko.ai. The five handle lead lists (find-leads), a first set of prospective buyers (first-customers), deal status (pipeline), incoming replies (triage-replies) and email drafting (write-sequence), and all of them use the same MCP (Model Context Protocol) server. This is the contents list of Meerko, a plugin on the Claude marketplace, and the server in question is the Meerko MCP server.